Case rounds and one-on-one meetings already work well for a civil rights clinic's supervising attorney, and she does not want software adding another layer of approvals. Anthropic's legal-clinic plugin offers the lighter-touch supervision style for this arrangement, selected in Part 3 of `/legal-clinic:cold-start-interview`.

With lighter-touch, outputs still carry the standard AI-assisted label and verification prompts, but there are no additional review gates. The plugin adds neither the review queue, where work waits for a professor's approval, nor extra flags. Supervision happens through the clinic's existing structure, such as her case rounds and one-on-ones, rather than through the plugin, which relies on those check-ins. If she later wants a queue or flags, she can change the style by editing CLAUDE.md, the clinic context file that setup writes.